**Q: Will Access Transparency tell me who at Anthropic viewed our content, and why?**

It tells you the team and the reason, but not the person. Individual employee identity is not disclosed, so `actor` has the same value on every `anthropic_access` activity in the Compliance API Activity Feed. These are the relevant fields:

```json
{
  "actor": { "type": "anthropic_actor", "email_address": null },
  "accessor_department": "Safeguards",
  "reason_code": "safety_review"
}
```

`accessor_department` is a string naming the Anthropic team that performed the access, such as `Safeguards`. `reason_code` is an enum giving the reason for the access, such as `safety_review`. Group or report by those two fields, since `actor` can't distinguish one event from another.